A recipe chatbot on Claude Fable 5.2 shows its answers word by word as they arrive. While a cook is away at the stove, the app replays the last request to keep the stored conversation from expiring. The developer copies every setting, fearing that any change will cause a cache miss, and the replay is refused.

The replay is a prompt cache keep-alive: the previous request re-sent with `max_tokens: 0`, which refreshes the entry's timer. The Claude API rejects `max_tokens: 0` together with `stream: true`, so the keep-alive should go out with `stream` off.

Dropping it costs nothing. Streaming is a transport option and is not part of the cached prefix, which is built from `tools`, `system` and `messages`. Keep those identical, turn streaming off for this one request, and leave it on for the cook's real questions.